**`./workshop demo` and `config.py`**

`./workshop demo` starts the Claude Agent SDK guided demo in Anthropic's agent-sdk-workshop repository. Run it from the repo root every time, or run the Python script directly:

```bash
./workshop demo
# or
python 01-guided-demo/agent.py
```

Pressing Enter at the prompt sends the default request, a briefing on the fictional company Tinplate Merchant Systems. Only `config.py` needs editing. It holds three boolean switches, among them `ENABLE_TOOLS` and `ENABLE_SUBAGENTS`, and all three are `False` by default.